**Q: The rules line in my outline is flagged as uncertain. That's built into the template, right, and not a sign that something broke?**

Right. In the outline template of the `/deposition-prep` skill, from the litigation-legal plugin in Anthropic's claude-for-legal repository, the "Applicable deposition rules" field carries the marker `[UNCERTAIN — verify currency]` as part of the template itself. The field lists FRCP 30, the state rule, the local rule or the standing order, with pinpoint cites. The marker tells the attorney to confirm that the cited rule is still current. The full line is:

```markdown
**Applicable deposition rules:** [FRCP 30 / state rule / local rule / standing order — with pinpoint cites] `[UNCERTAIN — verify currency]`
```